**My understanding is that a federation rule gives my external identity a token that's good across our whole Anthropic organization. Is that right?**

Not quite: the token is narrower than that. In the Claude API, a federation rule (the `BetaFederationRule` object) is an authorization rule that binds an external OIDC identity to Anthropic. The rule evaluates its match conditions and then mints an OAuth access token for the resolved target, such as a service account. That token is scoped to a single workspace, and the workspace has to be one where the rule is enabled.

The one-workspace limit still holds when a rule is enabled for several workspaces. In that case the caller picks, at exchange time, which workspace the minted token is scoped to.